Ending up with a working analytics secret in a secrets manager takes one visit to claude.ai by a Claude Enterprise organization's primary owner. Under **Organization settings**, the **API** entry leads to https://claude.ai/admin-settings/api-access, where the **Analytics API** toggle is switched on first. Next comes **Create key** in the **Keys** section, followed by a name, the `read:analytics` scope, and **Create**. The secret shown at that point is copied and stored, and it is the Analytics API key for the Claude Enterprise Analytics API.